A founder launching a meal-planning app asked a language model for a landing page, gave it no style direction, and got something that felt oddly familiar. A friend glanced at it and said, "AI made this." Anthropic's November 12, 2025 article "Improving frontend design through Skills" describes the pattern: when an LLM is asked to build a landing page without guidance, it will almost always settle on Inter fonts, purple gradients on white backgrounds and minimal animations. Anthropic says this matters to developers of customer-facing products, because the generic aesthetic undermines brand identity and makes AI-generated interfaces easy to recognize and easy to dismiss. The condition is the absence of guidance. The article's remedy is to supply direction, for example by telling Claude to "avoid Inter and Roboto."